Pick a single kind of compaction for each Claude SDK tool runner. A runner that is already configured with a compaction edit can't also send an on-demand compaction request, the summarization call enabled by the `compact-2026-09-04` beta. When no such edit is present, the runner assembles the on-demand request from its own parameters and drops the context management field from that request. The field in question is `context_management`, written `ContextManagement` in Go and C# and `contextManagement` in PHP and Java.